Step 2 of the bid/no-bid process in the Claude for Manufacturing `customer-inquiry-intake` skill scores the recommendation on three inputs, weighted by the estimator's own priorities where those are known. The first is capability: how far inside or outside the plant's demonstrated envelope the job sits. The second is the set of constraint violations found in step 1, the manufacturability check: how many, how severe, and whether each has a plausible workaround. The third is actual cost on comparable prior jobs, drawn from closed work orders in the ERP (NetSuite or Infor M3).